Effort in the Claude API can be changed while a conversation is under way, and there are two ways of doing it. Both are described at `https://platform.claude.com/docs/en/build-with-claude/effort.md`. The same page lists the levels of the effort parameter, lays out the tradeoffs between cost and quality that come with them, and explains how effort interacts with thinking.